Authenticating with an API key on Claude Platform on AWS takes an IAM permission that a statement scoped to a workspace ARN does not supply, even when that statement allows `aws-external-anthropic:*`. The permission corresponds to no route and binds to no workspace, so it needs its own `Allow` with `Resource: "*"`. SigV4-only principals can skip it. The action is `CallWithBearerToken`:

```json
{
  "Effect": "Allow",
  "Action": "aws-external-anthropic:CallWithBearerToken",
  "Resource": "*"
}
```